**I assume searching saved notes in Cowork Memory is plain keyword matching and nothing more. Correct?**

No, keyword matching is only one of two options. The `mem-search` skill in the Cowork Memory plugin searches persistent memory using keyword or semantic search, and the Claude marketplace listing identifies the semantic method as TF-IDF. The skill is meant for questions such as "do we have any notes on X", "what do we know about Y" or "did we decide anything about Z", and for requests that begin "search memory for". The persistent memory it searches is the context that the plugin keeps across Cowork sessions.